`client.beta.organization.users` is the Python SDK accessor for organization members in the Claude Admin API, the API for managing an Anthropic organization programmatically. It wraps the REST path `/v1/organizations/users` and offers three methods: `list`, `update` and `remove`.

```python
members = client.beta.organization.users.list(limit=10)
```

The `ant` CLI mirrors those operations as `ant beta:organization:users list`, `ant beta:organization:users update` and `ant beta:organization:users remove`.